After an SDK upgrade, the developer of a spreadsheet-cleaning agent notices that requests in its tool loop have become small, although the agent's code is unchanged.

The agent uses the Claude SDK's beta tool runner. In releases that ship the message thread helper (for example Python `anthropic` 2.2.0 or TypeScript `@anthropic-ai/sdk` 1.2.0 and later), the runner uses a message thread by default on platforms that support threads. A message thread is a beta Messages API feature: the Claude API keeps the conversation for a short time, so each later request carries only the new messages.

No fallback code is needed for refusals. The runner's thread uses `continue_unthreaded`, so after a `thread_unsupported_request` error it re-sends that turn, and every later turn, without `thread`. While on a thread, `system` and `tools` can't change between turns. Threads leave pricing and rate limits unchanged and cache nothing on their own.